**Q: If I diff the advisor tool's Messages API models, Claude API against Anthropic-managed Google Cloud, what shows up?**

A single line: Claude Mythos Preview. The Claude API lists it for the advisor tool, and Claude Models on Google Cloud (Anthropic managed) leaves it out. The remaining 18 models appear on both platforms, with beta status on each. They are the Fable, Opus, Sonnet and Haiku models plus Claude Mythos 5.2, Claude Mythos 5.1 and Claude Mythos 5.

The advisor tool pairs a faster executor model with a higher-intelligence advisor model that supplies guidance mid-generation. If a Claude API integration uses Claude Mythos Preview with this tool, choose a different listed model before moving it to the Google Cloud platform.